How does a workload holding only a signed JWT from its identity provider gain access to the Claude API? It presents the JWT, Anthropic validates it using trust rules configured in the Claude Console, and a short-lived Anthropic access token comes back. The returned token is tied to one of the organization's service accounts, which are named identities for workloads rather than people. This swap of a provider JWT for an Anthropic token is Workload Identity Federation.